**Our organization has Access Transparency turned on. Which Anthropic-run apps and plans still fall outside it?**

Several do. Access Transparency writes an `anthropic_access` event to the Compliance API Activity Feed when Anthropic personnel view covered content, but these surfaces don't generate such events:

- The Playground in the Claude Console is not covered.
- Claude for Enterprise (claude.ai seats) is not covered.
- Claude for Work is not covered.
- Claude Free, Pro, Max and Ultra are consumer plans and are not eligible.

A prompt you try in the Playground is therefore outside coverage, while prompts and completions sent through the Claude API at `api.anthropic.com` are covered.